One exporter serves five linked organizations at a sporting-goods group. The cycling brand, which manages its own encryption key, fails on transcript after transcript with a "temporarily unavailable" 503, and the retries slow everyone else's export.

When the Compliance API's local session messages endpoint (local sessions run on users' machines) keeps returning "Captured content is temporarily unavailable. Try again shortly." for an organization with a customer-managed key, treat the failure as persistent:

1. Stop walking that organization's transcripts.
2. Check the key's status in your key management service.
3. On a later run, restart each session's walk without `page`, because messages page cursors expire 24 hours after the walk's first page.

Everything else can continue. Transcripts in the other four linked organizations are unaffected, and so is session metadata everywhere, including the cycling brand's.